A true-crime podcast studio sells script drafts at a fixed price, so its finance lead needs to know what an unusual draft costs. Sometimes Claude Fable 5.2 (`claude-fable-5-2`) begins writing, declines partway, and `claude-opus-4-8` supplies the answer.

The studio is using server-side refusal fallbacks, a beta Claude API feature (`server-side-fallback-2026-07-01`) in which the `fallbacks` parameter names a model that re-runs a policy-declined request within the same call. Such a draft has two parts on the bill. The mid-stream decline is billed at normal rates. The rescue is billed at the fallback model's own rates, here those of `claude-opus-4-8`. Cache repricing is applied automatically.

These rules describe a decline that happens mid-stream. For a decline before any output, see [How refusals are billed](https://platform.claude.com/docs/en/build-with-claude/refusals-and-fallback#how-refusals-are-billed).